**Fresh Google Cloud project, and I'd like to use the Claude models that Google itself runs. What has to be switched on first?**

You're after Claude Models on Google Cloud (Google managed), which Google operates as part of its Agent Platform. On the project, enable the Agent Platform API, whose service name is `aiplatform.googleapis.com`. Then grant access with Agent Platform IAM roles.

You manage this offering in the Google Cloud console, and you'll find it there as Claude models in Model Garden (https://cloud.google.com/model-garden). Don't reach for `roles/claude.user` or its siblings `roles/claude.admin` and `roles/claude.viewer`: those roles are for Claude Models on Google Cloud (Anthropic managed), and access to that offering is granted separately.